Whether an approved company has terms to accept depends on what it wants for the Claude requests that it sends through a vendor. If the goal is to have the models that require data retention run under the vendor's Legacy zero data retention, there is nothing to accept, and that path is called the data retention exemption. If the goal is Anthropic's beta safeguards program, the company must confirm the program requirements and accept the terms in the Verification Portal, which is the path to Enterprise Frontier Safeguards (EFS).